Staff at a museum's collections office see the agent marked as busy, yet one cataloging step never moves forward. The app asks a curator for permission only after the agent stops working, and the agent hasn't stopped.

In Claude Managed Agents (beta), a tool call can wait for confirmation while the session stays `running`. This happens when the agent has workflow runs open or the session has async tools. Code that waits for `session.status_idle` therefore leaves the call unanswered. React to the tool call event itself: when an `agent.tool_use`, `agent.mcp_tool_use`, or `agent.custom_tool_use` event arrives with `evaluated_permission` equal to `ask`, answer it. In Python, inside the stream loop, with `approved_by_user` as your own function:

```python
if event.type in ("agent.tool_use", "agent.mcp_tool_use", "agent.custom_tool_use"):
    if event.evaluated_permission == "ask":
        approved = approved_by_user(event)
        client.beta.sessions.events.send(
            session.id,
            events=[
                {
                    "type": "user.tool_confirmation",
                    "tool_use_id": event.id,
                    "result": "allow" if approved else "deny",
                },
            ],
        )
```

An allowed custom tool call also needs your client to run the tool and send a `user.custom_tool_result`.